**My job asked the Claude artifact analytics endpoint for today's date and got an error. Then the counts I'd saved for an earlier day changed slightly. Is something broken?**

Both results are expected from Get Artifact Activity (`GET /v1/organizations/analytics/artifacts`) in the Claude API. Data typically becomes available with a 1-day lag, and the exact lag varies by query. When you request a date that is too recent, the error names the latest available day, so you can see which date to request instead.

A day's numbers may also be revised by a few percent over the following days. If you store the results, fetch recent days again later rather than treating the first response as final.